A Claude Code mod test can keep going even though half of the `session.start` hook never ran. This happens when the hook calls `$.command.register` with nothing in the test to answer it: the call rejects, the test kit drops the hook, and any setup after that line is lost without an immediate failure. You see the skipped hook in the `the engine reported:` block only if some later assertion fails. The underlying error is `no implementation for command.register`, and registering the stub `on('command.register', () => ({ value: undefined }))` resolves it.